**Q: My first turn stalls while MCP servers connect. Can I shorten or skip that wait in the TypeScript Claude Agent SDK?**

Yes. Version 0.3.274 added `CLAUDE_CODE_MCP_STARTUP_WAIT_MS`, which you pass via `env`. It bounds the first-turn wait for connecting MCP servers, and `0` disables it.

That version also stopped the first turn from waiting up to 2 seconds for servers from settings files or plugins whose tools are deferred by tool search. Servers passed in `options.mcpServers` were still awaited.

One exception came later. Version 0.3.284 changed the first turn to still wait up to 2 seconds for connecting servers named in `allowedTools` or by an `mcp_tool` hook, even with the variable set to `0`.